The filter is finished and hosted, but the developer of a bike-share company's staff tooling can't connect it to the Claude chats that it should screen. Her account isn't allowed to change the setting.

The feature she needs is Inference hooks, which sends governed prompts to an AI security server (an HTTPS service that the organization or its security vendor operates) for an allow or deny verdict before inference runs. Two conditions apply. The company must be a Claude Enterprise organization, since no other kind can use Inference hooks. Whoever configures them also needs the `organization:manage` permission in claude.ai, and only the Owner and Primary owner roles hold it. She can keep building the server herself, and she asks an Owner or the Primary owner to do the setup.